Priya maintains a billing service and has left a long refactor running in Claude Code without a terminal attached. Halfway through she switched to a different model and raised the effort, and she keeps a sticky note of those choices in case she has to set them again after the process gets restarted.

She can drop the note. Her task is a Claude Code background session, the kind listed in agent view (`claude agents`, in research preview). The supervisor, the process that hosts background sessions, may later stop and restart a session's process. When it does, the permission mode, model, and effort chosen for that session all persist, along with the configuration flags the session carries. A model changed mid-session with `/model`, or an effort changed with `/effort`, is kept too, so Priya's refactor comes back with the values she picked.